`desktopHome` is a configuration key that Claude Desktop v2.31226.0 (2026-10-08) added for third-party deployments. It controlled Unified Claude (beta), which combines Chat and Cowork into one experience with Cowork's agentic capabilities. The value `standard` turned Unified Claude on. The value `off` turned Chat and Cowork off entirely and left Code unaffected. A value the app did not recognize, such as the capitalized `Standard`, read as `off`. A configuration without the key stayed on the existing Chat and Cowork split until November 10, when Unified Claude was to go on for all orgs.